Page 1, not page 0, is the first page when a PDF is opened with Mozilla's PDF.js. Reaching it requires starting the load, awaiting the `.promise` of the loading task that comes back, and then awaiting `getPage(1)` on the resulting document, whose `numPages` property reports the total. In Anthropic's PDF skill reference in anthropics/skills, the call that starts the load is `getDocument` from the pdfjs-dist package, imported as `pdfjsLib`.

```javascript
const loadingTask = pdfjsLib.getDocument('document.pdf');
const pdf = await loadingTask.promise;
console.log(`Loaded PDF with ${pdf.numPages} pages`);
const page = await pdf.getPage(1);
```